The treasurer of a community theatre assumes that the older model behind the season-brochure writer must be the bargain choice. Base prices per million tokens say otherwise for Claude Opus 4.5:

| Model | Input / output |
| :---- | :---- |
| Claude Fable 5.2 | $8 / $40 |
| Claude Opus 4.5 | $5 / $25 |
| Claude Opus 5.6 | $4 / $20 |
| Claude Sonnet 5.6 | $2 / $10 |
| Claude Haiku 5.5 | From $0.10 / $0.50 |

Of the four current models, three are cheaper per token than Claude Opus 4.5, and Claude Fable 5.2 alone sits above it. Claude Opus 5.6, the recommended replacement for the deprecated Opus 4.5, charges $1 less per million input tokens and $5 less per million output tokens. The Haiku 5.5 figures are starting prices, and all rows are base rates before batch or prompt caching discounts.